**I've got two features going and I opened two Claude Code sessions in the same folder. I'm worried they'll stomp on each other's edits. Is there a cleaner way?**

Give each session its own checkout, so that separate pieces of work can't collide. How you get one depends on where you run Claude Code.

From the shell, the `-w` flag starts a session in a new worktree, which is a fresh checkout of your repo:

```bash
claude -w feature-auth
```

In the desktop app, turning on the **Worktree** option does the same thing. Anthropic-hosted cloud sessions each get their own checkout.

Keep in mind that a new worktree lacks gitignored files such as `.env`, and its dependencies aren't installed yet.